On her first day as a QA tester, Mei-Ling is handed an HTML page showing a code change and told to leave feedback on it. She asks a colleague what she can actually click.

The page was built from the playground skill's diff review template, in the playground plugin of the GitHub repository anthropics/claude-plugins-official. That template defines four controls. For line commenting, clicking any diff line opens a textarea below the line. A comment indicator, which is a badge on commented lines, shows which lines have feedback. Save and Cancel buttons in the comment box persist or discard the comment. A button in the prompt panel copies all comments to the clipboard.

Mei-Ling therefore clicks a line, types, and presses Save to keep the remark or Cancel to drop it. The badges tell her where she has left feedback, and the copy button gathers everything when she finishes.